For private credit, Anthropic's guide "The AI Investment Firm" lists three starting points with Claude: financial spreading, the credit model, and the credit memo. The distinctive process it gives for these firms is covenant and borrower monitoring across the book. In that process, each amendment and waiver request is read against the original terms.